**Q: How many static headers can Inference hooks send to my server, and can I edit just one later?**

Up to 16. In Claude Enterprise Inference hooks, **Custom request headers** accompany every verdict request, which lets your AI security server (the endpoint answering allow or deny) authenticate the caller. Values are limited to printable ASCII.

Editing one in isolation isn't possible. Values are write-only: they're stored encrypted and never shown again, and after a save claude.ai displays just the header names. Saving any change to the headers therefore requires re-entering every value. With five headers configured, updating the third means typing all five again, so keep your own copy of the values.